**I've added all the includes for the Zoom Video SDK on Windows. I also saw an all-caps line in some sample code that looked like a using statement. What namespace line am I supposed to write?**

You have two options, both shown in the Windows API reference of the partner-built Zoom plugin (anthropics/knowledge-work-plugins):

```cpp
// Namespace
using namespace ZOOM_VIDEO_SDK_NAMESPACE;
// Or use macro
USING_ZOOM_VIDEO_SDK_NAMESPACE
```

The first is an ordinary C++ using-directive, `using namespace ZOOM_VIDEO_SDK_NAMESPACE;`. The second is the macro `USING_ZOOM_VIDEO_SDK_NAMESPACE`, which fits your description of an all-caps line. They are alternatives, so pick one. As written in the reference, the directive ends with a semicolon, the macro has none, and both come after the `#include` lines.